A research team's channel lets Claude reach any site, a setting added months ago that the team relies on. Their administrator, Farid, recently linked an AWS role for the workspace, and AWS refuses the channel's requests for lacking valid credentials. Deleting the open setting for good isn't acceptable.

In Claude Tag, that setting is a `*` allowed domain entry, which attaches no credential. It overrides a federated connection, such as this role from federated agent access, when it applies at a narrower scope, or at the same scope and was added first. Farid can keep an entry that covers other hosts too:

1. Apply the connection's bundle at the entry's scope or a narrower one, here the channel.
2. Remove the `*` entry.
3. Add it again with the same settings, so that the connection is the older of the two.